**Non-promptable offerings: two cases with their own starting points**

A non-promptable offering is one where your product determines what Claude can be used for, and who must be eligible depends on what you offer and where. With Enterprise Frontier Safeguards (EFS) on a cloud platform, a category that includes Claude Platform on AWS, begin with the requirements for each kind of offering. With zero data retention (ZDR), which applies to certain models, ask your Anthropic account team how the eligibility check applies to your end customers (your own customers).